An IT administrator at a university lab is entering contracted rates for Claude Code, but the lab's machines run a mix of old and new versions. She needs one rate table that works on all of them.

In the managed `modelPricing` setting (Claude Code v2.1.242 or later), each row under `overrides` needs five rates: `input`, `output`, `cacheRead`, `cacheWrite5m` and `cacheWrite1h`. There is one exception: the legacy `cacheWrite` field fills in whichever of the two cache write rates isn't set. Versions before v2.1.334 require `cacheWrite`, so she includes it:

```json
{
  "modelPricing": {
    "overrides": {
      "claude-sonnet-4-6": {
        "input": 2.4,
        "output": 12,
        "cacheRead": 0.24,
        "cacheWrite": 3
      }
    }
  }
}
```

These example rates are USD per million tokens. With neither newer field set, the 3 stands in for both. If she adds `cacheWrite1h`, `cacheWrite` fills in only `cacheWrite5m`.